Security and governance controls already set in a user's Yardi configuration are the ones under which Claude conversations about that leasing data are said to run. The claim comes from a Claude marketplace listing, which reads: "All interactions operate within the security and governance controls of your existing Yardi configuration." That listing belongs to the Yardi Deal Manager plugin.